The Admin API gives Claude Enterprise organizations that manage limits across many groups a way to run cost-control workflows as scripts. Typical uses include automating the review of increase requests, flagging members who are near their limits, and surfacing usage that is changing rapidly. It can read each member's effective limit and month-to-date spend, and it can set or clear per-user overrides. Group limits, seat-type limits, org-level limits and pooled group budgets are outside its reach and are still configured in Organization settings.